A developer building a recipe-planning assistant wants to open a conversation the moment a user taps "Start", so she goes looking for the call that begins one. She has nothing saved yet for that call to point at.

In Claude Managed Agents (beta), creating an agent is step one of every flow. An agent is a saved configuration, made with `POST /v1/agents` (CreateAgent), and a session requires one that already exists. She creates the agent first, then calls `POST /v1/sessions` (CreateSession) and names it in the `agent` field. A bare string such as `agent="agent_abc123"` selects the latest version.

In the Python SDK, the order is `client.beta.agents.create` followed by `client.beta.sessions.create`. Both send the `anthropic-beta: managed-agents-2026-04-01` header automatically.